The Q4 ("Outputs") rule in the launch-your-agent skill says that v0, the first version of an agent on Claude Managed Agents, never sends, posts, merges or deletes in external systems. Drafting is the deliverable. The send button stays human, or is gated by the `always_ask` permission policy, until the founder trusts the agent. The skill also tells Claude to say what the guardrail actually is, in words like "the agent drafts; sending is wired later through a connector with an ask-before-send gate", rather than just "it can't email".